**Q: Anthropic's policy for Claude Code welcomes outside researchers who report security bugs, right?**

Yes, and it speaks specifically of researchers acting in good faith. The security policy in the anthropics/claude-code GitHub repository, the file SECURITY.md, says: "We appreciate the work of security researchers acting in good faith in identifying and reporting potential vulnerabilities." Just before that sentence, Anthropic states that the security of its systems and user data is its top priority. The document opens by thanking readers for helping keep Claude Code secure. Researchers with a validated vulnerability are asked to report it through the submission form on HackerOne, where Anthropic's security program is managed.